**Choosing an authentication method so that name and URL match**

A small invoicing startup serves its Model Context Protocol (MCP) server from its own domain, `example.com`. The founder was about to publish under his personal GitHub account, but he worries that customers will not connect that name with the company's address.

The MCP Registry, currently in preview, offers a better fit. A publisher whose remote URL is on a domain they control should consider DNS authentication or HTTP authentication, because the server name then reflects that domain:

```json
"name": "com.example/invoicing",
"remotes": [
  {
    "type": "streamable-http",
    "url": "https://invoicing.example.com/mcp"
  }
]
```

Users can now see that the name and the remote URL belong to the same publisher. The match is visible, not enforced: the Registry verifies control of the namespace in `name` and does not check that the URL is on that domain.